**My test suite takes about 12 minutes and the agent runs it through `bash`. What are my options?**

Move it out of `bash`. In a Claude Managed Agents session created with async tools (the setting that lets the agent keep working while its tool calls run), each call keeps its time limit, and for `bash` that is about 5 minutes.

A custom tool can work, depending on who serves it. If `EnvironmentWorker` or the session tool runner serves the tool, the call gets 325 seconds, which is still too short for your suite. A custom tool that your own code answers without either helper has no time limit. Define the test run as a custom tool, pick up its `agent.custom_tool_use` event in your client, run the suite, and send a `user.custom_tool_result` when it finishes.